**Before I run this demo: which of my local files get mounted, and are any of them writable from the containers?**

Three paths are mounted, and none is writable. Every volume in the Compose file of the MCP tunnels quickstart for Claude Platform (research preview) ends in `:ro`, the read-only flag.

The `mcp-proxy` service receives its config file and the directory holding the certificates:

```yaml
volumes:
  - ./config/mcp-proxy.yaml:/etc/mcp-gateway/config.yaml:ro
  - ./data:/data:ro
```

The sample MCP server, `hello-mcp`, receives its script:

```yaml
volumes:
  - ./hello_server.py:/app/hello_server.py:ro
```

The third service, `cloudflared`, declares no volumes in the quickstart's `docker-compose.yaml`.